**Your own bucket can feel the effect of a customer's attach**

Even the bucket that your organization uses for itself isn't isolated from the change: attaching a customer's bucket can alter whether Transcripts and Safety Cases arrive in your organization's buckets. Two preparations come first on Claude Platform. Learn what the customer can see once the bucket is connected. Then, for as long as Enterprise Frontier Safeguards (EFS) is in beta, speak with your Anthropic account team ahead of attaching the bucket or registering the customer's key.